A platform engineer at a logistics company runs agents on Amazon Bedrock and keeps her infrastructure in Terraform. She wants a place where an agent's memories can be kept, and she wants that place defined in code next to everything else her team manages.

The Anthropic Terraform provider has a resource for this: `anthropic_beta_bedrock_memory_store`. It manages a `memory_store` on Amazon Bedrock, which is a named container for agent memories. Once the store exists, it is attached to a session via `resources[]`.

The provider manages an Anthropic organization and Claude Managed Agents resources as code. It is in public beta, so breaking changes may require updates to her configuration. `terraform init` installs it from the Terraform Registry for any configuration that uses `source = "anthropics/anthropic"`, which is the provider's only official source address.